**A foreground command outlasts its timeout in Claude Code**

When a command running in the foreground hits its timeout, Claude Code can shift it to the background instead of ending it. Claude sees a result such as `Command did not complete within its 120s timeout and was moved to the background`, where the number reflects the timeout in force, along with the task ID and the file that the output is being written to. If you want timed-out commands to stop, turn this auto-backgrounding off, either by running in bare mode or by setting `CLAUDE_CODE_DISABLE_BACKGROUND_TASKS=1`.